`more-gohighlevel-tools` is the skill in MakeBox AI's Contact Manager for GoHighLevel plugin for Claude that goes beyond contacts. It reads or changes any part of GoHighLevel other than contacts, and it shows everything MakeBox can do there. According to its description, it should be used when no other installed skill fits.